Mei, an engineering manager at a payroll software firm, is puzzled. Her developers can look up errors while chatting in their terminal, yet the scheduled morning report is refused under the company's sign-in policy. She asks why one works and when the other will.

Her report is the Sentry triage quickstart for Claude Managed Agents in anthropics/claude-quickstarts. Its README states the limit: the Managed Agents vault can send only `Bearer`, while Sentry's hosted MCP server accepts organization-issued tokens only as `Authorization: Sentry-Bearer <token>`. The quickstart therefore cannot serve organizations that reject user-bound OAuth tokens until the platform adds an authorization-scheme option to `static_bearer`, one of the vault's MCP credential types.

The interactive path through the Sentry plugin for Claude Code is unaffected, because Claude Code holds that OAuth session itself. That explains why Mei's developers keep working while the scheduled run fails.